**My cases include a diagram, a config file and a source snippet. Will those clutter the hillclimb report, or can readers collapse them?**

Readers can collapse all three, since every attachment kind in a hillclimb `report.html` has a Hide/Show toggle. How each one looks depends on the `kind` of its `Attachment` in `state.json` (schema v2). Kinds `image` and `svg` render inline. Kinds `json`, `text` and `code` are placed in a `<pre>` block.

```json
[
  { "kind": "svg",  "ref": "inputs/diagram.svg" },
  { "kind": "json", "ref": "inputs/config.json" },
  { "kind": "code", "ref": "inputs/parser.py" }
]
```

The diagram displays as a picture, while the config and the snippet show as preformatted text. Size is the exception: a path-referenced file larger than 2 MB isn't inlined and appears as a download chip.